**Grouping by supplier and skipping bad scans**

A bicycle shop chain digitizes paper delivery notes. The first big job divided them by date, but the buyers think in suppliers, and they would prefer that an unreadable scan be skipped and listed instead of halting everything.

In Claude Managed Agents (beta, header `managed-agents-2026-04-01`), the agent writes the workflow, a program that runs many agents and combines their results, and a workflow run executes it. You can guide how a run does its work, including how it splits the work and what it does when an agent fails, by telling the agent. The developer writes: "Split the notes by supplier. If an agent fails on a note, continue and report which notes failed." Asking for that report matters because a run whose program handled a failure can still end `completed`.